`apiKey` and `azureADTokenProvider` are the authentication options of the `AnthropicFoundry` client in `@anthropic-ai/foundry-sdk`, Anthropic's TypeScript SDK for the Claude API on Microsoft Azure AI Foundry. The `apiKey` option authenticates with an API key. The `azureADTokenProvider` option selects Azure AD (Microsoft Entra) authentication, which is used instead of an API key.

```ts
// API key
new AnthropicFoundry({ apiKey: process.env.ANTHROPIC_FOUNDRY_API_KEY, resource: 'example-resource' });

// Azure AD, with a provider from getBearerTokenProvider in @azure/identity
new AnthropicFoundry({ azureADTokenProvider, resource: 'example-resource' });
```